`.spec.runtimeClassName` and `.spec.nodeName` are the pod fields that show whether self-hosted Claude Managed Agents sandboxes on Kubernetes are set up correctly for `runc`, the standard container runtime. Read them on the session's sandbox pod, which has the label `anthropic.com/role=sandbox` and lives in the `cma` namespace. The first field should contain `runc`, and the second should name one of the nodes reserved for sandboxes. The `runc` RuntimeClass itself should also report `runc` as its handler.